**Q: We want to know what each project team costs in Claude Code usage through our Claude apps gateway, but I don't want to touch anyone's limits. Possible?**

Yes, by logging spend by group. Pick a group that your identity provider (IdP) sends for the team's members and set that group in their Claude Code settings with the `attributionProject` key. Once `billing_group_tag` is set in the `admin:` block of `gateway.yaml` and developers' sign-ins have renewed, the gateway logs that group alongside the tokens and cost of their requests. Caps, pooled budgets (one monthly budget for a whole group), and routing all stay as they are. Before starting, upgrade every gateway replica to Claude Code v2.1.327 or later; developers' machines need v2.1.327 or later too.